**Code review: a runbook for turning on EFS in a linked workspace**

A teammate proposed these steps for enabling Enterprise Frontier Safeguards (EFS) in a linked workspace, meaning a Claude Platform workspace tied to one customer's user profile. The customer holds the bucket and uses a key, and the workspace is not on Legacy zero data retention (Legacy ZDR).

> 1. Attach the bucket through the Admin API, setting only `safeguards_storage`.
> 2. Turn off Anthropic Human Review in a second call.
> 3. Send a short test request.
> 4. Attach the key.

**Step 1.** `transcripts_storage` is missing. The attach request must set it to the same bucket as `safeguards_storage`. Our service is in Go, where the fields are `TranscriptsStorage` and `SafeguardsStorage`, as in C#. Java and PHP call them `transcriptsStorage` and `safeguardsStorage`. Please also note that the credential must be one that can attach storage.

**Step 2.** Merge this into step 1. Attaching the bucket and turning off Anthropic Human Review belong in one request.

**Step 3.** This is out of order. For a customer who uses a key, no request may pass through the workspace until the key is attached, and a test request counts.

**Step 4.** A separate, later request for the key is allowed. Putting the key in the same request as the bucket is also allowed. Either way, move the test after it.

Revised order: one request for the bucket, both storage fields and Human Review; the key in that request or the next; traffic only afterward.